**Permission mode** is a message box setting in Claude that affects whether you approve Microsoft 365 connector changes. If your message box has it, select **Manual**, which can also read **Manually approve**; in Claude for iOS and Android, select **+** to find it. New conversations can start in **Auto**. In that mode, Claude can use a tool set to **Needs approval** without asking, unless an automated check flags the action as risky. The check can miss risky actions, and selecting **Skip all approvals** in Cowork removes the check too.